The S&P Global plugin's Claude Marketplace listing illustrates on-demand tear sheet generation with this example prompt: "Make a corporate development tear sheet on BNY Mellon". According to the listing, the result is a cleanly formatted document containing financials, peer comps, fit analysis and integration considerations. The content is sourced from S&P Capital IQ.